Prompt caching is one of the free-win cost levers on the Claude API, meaning that it lowers what a project pays without lowering output quality. As a free win it is applied early, before tradeoffs such as effort or model choice are considered. It is also meant to last: once enabled, caching stays on permanently and is not switched off when a cost-reduction pass is over.